"Present" in the Claude Slides toolbar starts a presentation without leaving Claude. By keyboard, press Tab until you reach "Present," press Return to open its menu, then press Return on "Present." While presenting, Right arrow, Down arrow, Page Down, or Space shows the next slide, and Left arrow, Up arrow, or Page Up shows the previous one. Home and End go to the first and last slide, 1 to 9 jumps to that slide if the deck has that many, and F turns full screen on or off. Escape ends the presentation, and focus returns to "Present."